**Q: In the Zoom plugin's production webhook server, the signature check runs on every request before anything else, right?**

Not on every request. The `POST /webhook` handler in `webhook-server.md`, an example in the partner-built Zoom plugin of anthropics/knowledge-work-plugins, looks first for CRC (Challenge-Response Check), the validation request that Zoom sends to a webhook URL. When the event is `endpoint.url_validation`, it answers through `handleCRC` and returns, so no signature check happens. All other events go on to `verifySignature`, and a failure there gets 401 Unauthorized. The handler body sits in a `try` block whose `catch` responds with 500 Internal Server Error.

```javascript
if (event === 'endpoint.url_validation') {
  return handleCRC(req, res);
}

// Verify signature
if (!verifySignature(req)) {
  console.error('Signature verification failed');
  return res.status(401).send('Unauthorized');
}
```